A hospital board member named Tomás is reading a proposal to overhaul the organization's security. He wonders why the industry moved away from the older approach of building a strong wall around the company network, and he asks the IT director what changed.

The director points to Anthropic's guide on Zero Trust for AI agents. Zero Trust is a security approach whose premise is to trust nothing, verify everything and assume breach has already occurred. According to the guide, the idea dates to 1994 but gained real momentum after high-profile breaches exposed the limits of perimeter-based security, the wall-around-the-network model Tomás had in mind. The guide says those breaches pushed the industry to rethink its foundational assumptions, and that this shift later produced concrete guidance from NIST and the National Security Agency.